One Claude organization carries everything at a veterinary scheduling company: staff prototypes, an internal help bot, and the live traffic of the clinics that pay for the product. The developer now wants to extend enterprise safeguards to those clinics and asks whether the setup can stay.

It can't. When you offer Enterprise Frontier Safeguards (EFS) to your own customers, called end customers, you serve all of them from an external organization and keep it separate from the organization you use internally. The clinics' traffic moves to the external organization, while the prototypes and the help bot stay in the internal one.

Two platforms draw the boundary differently. With Claude Models on Google Cloud (Google managed), serve end customers from a separate project. With Amazon Bedrock, serve them from a separate account.